**Suppose I ask Claude something and Cafeteria just doesn't have data on it. I'm a little worried it will go off and file a request with their team without checking with me. Would it?**

No, the request goes out only if you ask for it. When Cafeteria's data doesn't cover your question, the Cafeteria connector for Claude can show you an offer for a custom research table. Seeing that offer and sending the request are separate steps. The connector passes the request to the Cafeteria team only after you ask it to, so you can look at the offer and take it no further.